**From plain PyTorch training code to a federated job**

Plain or manual PyTorch training code has its own route into NVIDIA FLARE (NVFLARE), separate from the skills for PyTorch Lightning and Hugging Face code. The existing code becomes a federated job through Client API model exchange, with local validation and job export as the other named parts. Within the NVIDIA FLARE plugin for Claude, this conversion is the job of `nvflare-convert-pytorch`.